**Best-effort storage in message threads and what it requires**

Message threads (beta) let the Claude Messages API hold a conversation briefly, on a best-effort basis. No response indicates whether the API stored a given turn. The application therefore stays the source of truth and needs its own copy of every message, including each of Claude's replies. It also needs a replay path, meaning code that resends the full conversation from that copy in a new create request (`"thread": {"type": "create"}`). Build that path at the outset.